Users of Kenji's remote coding service complained that the first words of an answer took a while to show up. He had one stopwatch number per turn and no way to split it into stages. His service is built on the Claude Agent SDK for TypeScript, where version 0.3.260 added four fields to the success result message for remote-session latency breakdowns: `first_content_frame_ms`, `first_stream_post_ms`, `first_stream_post_ack_ms` and `first_stream_post_wall_ms`. Kenji upgrades to 0.3.260 or later and logs the four values from each success result next to his own timing. All four fields are optional, so his logging code checks that each is present before recording it. They were added to the success result, so he reads them there and not from error results.